# When a vendor-link application needs Anthropic support

Most of an application for Enterprise Frontier Safeguards (EFS, in beta) or the data retention exemption can be completed unaided in the Verification Portal, the Anthropic site that a vendor's link opens. The four situations below can call for support. They apply to companies that use Claude through a software vendor's product.

1. **A cloud account was labeled wrongly.** While you link a cloud account in the application, the portal may ask if it serves internal use or customer use. Correcting the label afterward can take a support request.

2. **The EFS terms are closed to your company.** The sign is **You're approved** paired with **Set up organizations**. Click **Contact support** to pursue EFS. Support isn't the route to the data retention exemption, which you can still get at the setup step where Legacy zero data retention (Legacy ZDR) applies. That exemption runs Covered Models, the models that require data retention, under the vendor's Legacy ZDR.

3. **This particular organization can't accept the terms.** The page reads **Setup isn't open for this organization yet**. Your company does have approval, and the next action is **Contact support**.

4. **There is no approval and no stated time to retry.** **Not eligible yet** covers both an application that Anthropic didn't approve and an approval that ended. Support is the path only when the page is silent about reapplying. If it tells you when you can apply again, hold off until then and use **Apply again**.

Separately, tell your account team or Anthropic support which Anthropic access programs your organizations use, since some can't be combined with EFS. The Cyber Verification Program can.